**Following a model call to find its terms**

The provider at the end of the route decides which terms cover a model call from self-hosted Claude Managed Agents. A model gateway that forwards calls brings in the terms of whichever provider receives them. For two providers, the governing document, retention terms included, is the agreement between your organization and the cloud provider: Amazon Bedrock and Claude Models on Google Cloud (Google managed). A model's own data retention requirement, where it has one, still holds on any of these routes.